A mechanical engineer at a small plant has filled in a spreadsheet of bracket options by hand, each with its wall thickness and mass. She wants to add columns for how much each quality matters and a score per option, so everything sits in one file.

In the claude-for-manufacturing plugin (GitHub repository anthropics/claude-plugins-official), that table is a variant manifest: the handoff that the `design-space-explore` skill emits and the `trade-study-report` skill consumes. A person can also author it by hand. The variant manifest contract limits it to design variants and their measured properties. Criteria, weights and scores are not carried in it. They belong to the trade study matrix, which `trade-study-report` loads separately. She should therefore leave rows such as `variant_id`, `parameter_values` and `properties` in the manifest and put the criteria, weights and scores in the matrix.